"A profile built from a forced fit is worse than a sparse profile built from what's actually true." That is the reasoning behind how Anthropic's corporate-legal plugin treats a user, such as a maritime or tribal court practitioner, whose work matches none of the usual practice settings. Claude is told to ask for a free-form description, construct the practice profile from it, and mark each template field as filled, adapted or left empty for not applying. The rule is in the `/cold-start-interview` skill in anthropics/claude-for-legal.